# How to review a morning report from a plant with a thin setup

A plant using Anthropic's Claude for Manufacturing plugin may lack several inputs that the daily-production-report skill can use. These checks show whether the morning report has followed the skill's rules for those gaps.

1. **Read the freshness banner.** This required banner sits directly under any safety blocks. If no connector to a CMMS (maintenance management system) such as Limble is live, it should name maintenance as export-sourced so that nobody takes it for live data. The skill holds that Chain 3, the overnight "Morning plant pulse", is not meaningfully affected, since export cadence already suits an overnight batch.

2. **Find the production-day convention.** At a site where three shifts cross midnight, the rule that attributes work to a production day is configured per site. The report should state the convention in use.

3. **Look at output against plan.** This comparison cannot be computed without a planning export. In that case, expect actual output and a statement that plan comparison was unavailable.

4. **Check for week-over-week movers.** When neither the history nor the exports hold an earlier day, the comparison is skipped, so its absence is correct.

5. **Go to the floor view.** This is the schematic that draws each machine's figures where it sits. With no floor layout on file, it is a single line saying that none is on file and how to set one up. Nothing else in the report changes.

6. **Read the floor view's legend.** If the plant has not confirmed its own OEE (overall equipment effectiveness) thresholds, the defaults apply and should be labelled as defaults.